Adjacent competitors, in the competitive-brief skill of Anthropic's product-management plugin, are products that do not compete today but could. The skill names three types. One is companies with similar technology, customer base or distribution that could expand into the team's space. Another is larger platforms that could add the product's functionality as a feature. The third is startups attacking a niche that could grow into the core market.